Within 24 hours is the deadline for telling the sponsor about a major protocol deviation, and the institutional review board (IRB) must hear of it as well, per the IRB's requirements, typically in 5-10 days. Minor deviations still reach the sponsor, but by routine reporting when data are transmitted. Each site records its deviations in a deviation log. These reporting rules come from Section 10.10 of the protocol guidance in Anthropic's clinical-trial-protocol skill, published in the anthropics/life-sciences repository.